**Why order matters when approving a Slack channel for Claude Tag**

Public Slack channels are open to Claude by invitation from any member. An organization that has to approve each channel first builds an allowlist with the Claude Tag API, which is in beta and limited to Claude Enterprise organizations. Two orderings decide whether the rollout goes smoothly.

The first ordering is inside a single approval. The channel is set up with `enabled` set to `true` (the name is `Enabled` in C# and Go). Right after that, each Bundle that the channel needs is attached. A Bundle is a named set of access, and attaching it immediately is what gives the channel's first session its tools. An approval script should therefore treat setup and attachment as one unit of work and leave no pause between them.

Such a script doesn't need a separate path for channels that were set up earlier. Suppose that a support channel already stores its own instructions. Running setup on it with `enabled` set to `true` leaves those instructions and the rest of its settings in place.

The second ordering spans the whole rollout. The allowlist has two halves: Claude on in every approved channel, and Claude off by default. The approvals come first, because the steps that turn off the default also turn Claude off in channels that people are using. A team whose channel is still waiting for approval, and which relies on the default, loses Claude when the default changes.